**Q: I manage a Rural Health Clinic. Someone at a conference told me that places like ours can get the nonprofit rate on Claude. True?**

Yes, that is true. Anthropic makes certain mission-based healthcare providers eligible for Claude for Nonprofits pricing, and Rural Health Clinics are among the types it names. The other named types are independent Critical Access Hospitals, Rural Emergency Hospitals and Federally Qualified Health Centers. The eligibility covers certain mission-based providers, not healthcare organizations in general. These providers sit alongside the other groups that can get the pricing, which are registered 501(c)(3) organizations, their international equivalents, and K-12 public and private schools.